Owen is writing a progress panel for a research assistant that splits work among helper agents. His first design opens a separate feed for every helper just to learn when it starts, pauses, retries or ends.

Managed Agents on the Claude API (beta) makes that unnecessary for status changes. A child thread is one created under a parent thread, announced by a `session.thread_created` event. The four thread status events (`session.thread_status_running`, `session.thread_status_idle`, `session.thread_status_terminated` and `session.thread_status_rescheduled`) are emitted on the thread's own stream. For child threads, they are also cross-posted to the primary stream.

Owen's panel can therefore follow the primary stream and see each child's status transitions there, telling children apart by `session_thread_id`, the public `sthr_` ID. If he also watches a child's own stream, he should expect the same transition to show up in both places.